**I'm benchmarking Claude Opus 5 against Claude Opus 5.5 from a Go harness with identical requests and no effort set. Is that a fair comparison?**

Not quite, since the two models start from different defaults. Effort is the parameter for cost-quality control, and with nothing specified Claude Opus 5 runs at `high` while Claude Opus 5.5 runs at `medium`. Claude Opus 5.6 and Claude Sonnet 5.6 default to `medium` too, so adding them to the benchmark raises the same mismatch.

To compare at one level, set it yourself on every request. In the Anthropic Go SDK that is `Effort` under `OutputConfig`. On Claude Opus 5.5, Claude Opus 5.6 and Claude Sonnet 5.6, where thinking is always on, `Effort` is also the way to control thinking depth.